`docker compose down` is the teardown step for tier 1, the Docker tier, of the Claude Cookbook recipe "Hosting your agent" (published May 22, 2026). That tier runs a Python research agent built with the Claude Agent SDK in a container on a local machine or a single VM. Run from the recipe's `hosting/docker` directory, the command first stops the agent container, then removes it, and finally removes the network that the deployment used.

```bash
cd hosting/docker && docker compose down
```